A skill with `context: fork` in Claude Code is a forked skill, a kind of subagent. When it runs in the foreground, it edits your working tree during your own turn, so `/rewind` restores its edits as usual. Forked skills run in the background by default; set `background: false` to run one in the foreground. A few situations put the fork in the foreground regardless of that setting.